**Comparison: settings, cost basis and Commits in the TRES Finance plugin**

Three skills in the TRES Finance plugin for Claude Code have neighbouring scopes. `tres-settings-management` lists commit strategy and cost basis strategy among its settings, while two other skills carry out cost basis work and Commits. A Commit is TRES's name for on-chain data collection.

| Skill | Purpose | Scope |
|---|---|---|
| `tres-settings-management` | Views and modifies configuration | Organization Settings and Platform Settings |
| `tres-cost-basis` | Manages cost basis end-to-end | Strategy, calculation, issues and exports |
| `tres-data-collection-commit` | Triggers a Commit | Wallets that are already onboarded |

The settings skill works through the TRES MCP GraphQL API. Besides the two strategies, it reaches feature flags, balance diff, ERP, pricing, sync boundaries, the enabling or disabling of platforms, and other config.

Strategy also appears in `tres-cost-basis`, with options that include FIFO, LIFO and AVG, but this skill covers more of the cost basis workflow via the TRES MCP. It can trigger a recalculation and show per-asset results. It handles financial issues, fixes for missing fiat, reevaluations/impairments and spec-ID rules, and it exports cost basis reports.

Triggering a Commit with `tres-data-collection-commit` pulls balances, syncs wallets and refreshes on-chain data. In the onboarding flow it comes between `tres-wallets-upload`, which onboards the wallets, and `tres-asset-balance-validation`, which validates their balances.